**Q: I exported my `sk-ant-...` key as `ANTHROPIC_API_KEY` like always. Is that correct for using `ant` against our self-hosted Claude Managed Agents server on Kubernetes?**

No. Your Claude API key is what the server uses for its model calls. The `ant` CLI needs the server API key, which was generated during the install and stored base64-encoded in the `CMA_SERVER__API_KEY` field of the `cma-server-keys` Secret, in the namespace `cma-server`. Read and decode it in one step:

```bash
export ANTHROPIC_API_KEY=$(kubectl -n cma-server get secret cma-server-keys -o jsonpath='{.data.CMA_SERVER__API_KEY}' | base64 -d)
```

Also set `ANTHROPIC_BASE_URL` to your server, which is `http://127.0.0.1:8400` when the port is forwarded to your machine. The command uses a new install's names. If your server values file has `earlierNames: true`, object and command names differ, so look those up first.